Gamma, an AI content creation platform on the Claude Marketplace, can "dramatically reduce presentation prep," according to its listing. The user supplies one of two inputs: a description of the topic or connected source material. From there, Gamma handles four parts of the work, which are structure, layout, imagery and copy.